**Could someone give me a checklist of everything a request needs so that my linked customer is the one charged?**

For Linked billing (in beta on the Claude API), a customer-paid request has these parts:

1. It comes from your app's operator service account, the non-human account in your Claude organization that bills linked customers.
2. The `anthropic-user-profile-id` header names the customer's user profile, the record in your organization that stands for that customer.
3. The body sets `bill_to` to `user_profile` inside `billing_policy`.
4. It carries the beta header `user-profiles-billing-2026-10-01`, which any request that sends `billing_policy` needs.

```json
{
  "billing_policy": { "bill_to": "user_profile" }
}
```

Requests that leave `billing_policy` out of the body don't need the beta header, and you pay for them.